Rafael heads sales at a logistics firm and worries that strict brand rules will make a cold email read like an enterprise proposal. He wants the company to sound like itself everywhere without every message sounding the same.

Tribe AI addresses this in Brand Voice, its plugin for Claude Cowork, with a key design decision: "Voice is constant, tone flexes." Its README calls this a clear mental model for enforcement. According to Tribe AI, the voice stays fixed while formality, energy and technical depth adapt automatically for cold emails, enterprise proposals and LinkedIn posts.

Rafael applies it with the enforcement command:

```
/brand-voice:enforce-voice Write a LinkedIn post announcing our new feature
```

The supporting detail, the "We Are / We Are Not" framework and a tone matrix, is in `voice-constant-tone-flexes.md` in the `brand-voice-enforcement` skill.